A procurement analyst reads Claude's changelog each week and forwards each entry to whichever colleague it concerns. One entry, "Cyber Verification Program now takes constrained product applications", leaves him unsure who should get it and whether his company's kind of account is covered.

The entry's labels answer both questions. The Claude changelog lists it under the Safeguards feature and the Security department, and gives the account types as Enterprise and API. He can send it to the security team and note that those are the two account types named. The entry itself announces that the Cyber Verification Program (CVP) accepts applications for constrained products, which customers use for defensive security work without directing the model or seeing its raw output. The CVP takes these applications for Defense Access, and data retention is required.